Amazon Bedrock and Amazon Bedrock (bedrock-runtime) are separate platforms in the availability lists for Claude's classifier refusals, the responses returned when a safety check declines a request. Both offer the feature in the Messages API, but their models differ. Claude Fable 5.2, Claude Mythos 5.2, Claude Opus 5.6 and Claude Sonnet 5.6 appear only under bedrock-runtime. Claude Mythos 5 goes the other way and appears only under Amazon Bedrock.